If an admin signs in to a Claude Tag Google connector with their own Google account, everything that account can see in Drive, Calendar, and Gmail becomes readable on request by anyone in a channel where the shared connector is on. Avoiding this takes an account that starts out empty, gains only the folders and calendars shared with it for Claude, and is recorded under its own identity in Google's audit log. A dedicated Google account made for the connector, for example `claude@yourcompany.example.com`, meets those needs.